Invalid JSON in a plugin's hooks.json file causes a loading failure when Claude Code starts. The structure and syntax of that file can be checked beforehand with this command:

```bash
scripts/validate-hook-schema.sh hooks/hooks.json
```

The tool being invoked is `validate-hook-schema.sh`, one of the development utilities that the plugin-dev hook-development skill from Anthropic provides in its `scripts/` directory.